**Q: One of my Agent Skill test cases takes about 3x longer than the rest. How do I find out why?**

Read that run's execution transcript, which is the full log of what the model did during the run. Checking for time and token outliers is a standard step in analyzing Agent Skill eval results, because aggregate statistics can hide such patterns. The duration and token count recorded for each run tell you that an eval is expensive, and the transcript is where you find the bottleneck. The same approach applies when the outlier is token usage instead of time: find the eval that stands apart from the others and go through its log.